After a colleague edited the organization's self-managed GitLab settings in Claude, a systems administrator wants to put things back as they were. He hopes the activity log holds the full old configuration, including the old secret.

The Claude Compliance API helps with part of that. Its `gitlab_configuration_updated` activity records previous/new field pairs, that is, a setting's value before and after, but only for settings that changed in the update. Untouched settings have no pair, so the event is not a complete copy of the configuration. Secret credentials are never recorded; the event shows only whether they were replaced. He can recover changed non-secret values from it and must find the old credential elsewhere.

The same rules apply to `ghe_configuration_updated`, which covers an admin updating a GHE configuration.

```http
GET /v1/compliance/activities?activity_types[]=gitlab_configuration_updated&activity_types[]=ghe_configuration_updated
```